Waiting for Seer, Sentry's root cause analysis, can take five minutes of a fix in the Sentry autofix quickstart. The agent can skip that wait if the host creates the Managed Agents session when `seer.root_cause_completed` arrives and puts `data.root_cause` into the kickoff message, which requires subscribing the integration to the `seer` resource. Outsiders can write the error data behind Seer's text, so it must be fenced as untrusted in the same way `kickoff()` treats the issue title, and nothing may read the delivery until the signature check in `src/app.ts` passes. The quickstart's CLAUDE.md lists this option as Seer webhooks.